**Where do I revoke a stale vault secret after a restore: in the database or somewhere else?**

*Two weeks after our last backup of self-hosted Claude Managed Agents, we swapped an API token in a vault for a new one. Now we're restoring that backup.*

Revoke it at the service that issued the token. The restored database carries the secrets as they stood when the backup was taken, so it holds your earlier token. Timing matters too, because the server can use those secrets the moment it starts. Do the revocation after swapping the databases and before starting the old server.

Credentials you removed from a vault since the backup get the same treatment as ones you replaced: revoke each at its issuer.